**Our cache-stability unit tests all pass, so I figure caching must be fine in production too. Can I skip checking the live commerce agent?**

No, passing tests can miss one class of problem. The commerce-prompt-caching skill in Anthropic's commerce-builder plugin (anthropics/commerce-agents) recommends a check in the deployed environment: run one three-turn conversation and read the usage of the second and third turns. A proxy or retry layer that rewrites requests shows up in that check "and nowhere else", in the skill's words.

In the reference agents, the numbers are in the `usage` that `turn_complete` carries. Zero cache reads on the second turn means the request prefix changed.